**Writing ignore and default rules for Tres Finance**

Keeping spam out of the journal takes a rule flagged `is_ignore: true`; transactions that match it are excluded:

```json
{
  "name": "Spam",
  "conditions": {
    "tags": ["SPAM"]
  },
  "accounts": {},
  "is_ignore": true
}
```

The default rule is flagged `"is_default": true` and becomes `type: "DEFAULT"` when applied through the upsertRule mutation. All rules carry `name`, `conditions`, `accounts` and `is_ignore`, with empty condition keys omitted; an `asset_class` entry holds `name` and `verification_status`. Together they form the JSON array `rules.json`, used by the tres-erp-rule-suggestions skill in the TRES Finance plugin.